**An in-house, non-Claude model answers simple FAQ turns in our support bot. Do we have to start a fresh Claude conversation after each one?**

No. The Claude API's preserved thinking, in which earlier `thinking` blocks are replayed and checked against the conversation before them, tolerates those turns on two conditions. First, append each turn after the existing history as an ordinary assistant message that holds `text` and `tool_use` content and no `thinking` blocks. Second, change nothing that came earlier.

If both conditions hold, the thinking that Claude produced before the FAQ turn stays valid. Thinking that Claude Fable 5.1 produces after the FAQ turn stays valid as well. Inserting the turn in the middle of the history, or rewriting an older message to fit it, falls outside those conditions.